While writing an internal wiki entry on the agent that tidies fixture lists for an amateur sports league platform, a developer reaches a standard template row labeled "HIPAA status." The product has no such requirement, but the template asks for an accurate answer. He wonders whether the answer differs because the agent's commands run on the league's own machines.

It doesn't differ. Claude Managed Agents is not eligible for HIPAA, and this applies to all Managed Agents sub-features. Self-hosted workers, the beta processes that claim sessions and run their tool calls on your infrastructure, are one of those sub-features. The row reads "Not eligible."

The neighboring row on zero data retention (ZDR) is a possible cause of confusion. Managed Agents is not eligible for ZDR either, but that rule has an exception for self-hosted Managed Agents under Legacy ZDR. The HIPAA status lists no such exception.